**Troubleshooting: a shared MCP resource that nobody can account for**

**Symptom.** A maintainer in the Model Context Protocol (MCP) project comes across a shared resource, such as a domain or a mailing list. Its original creator has moved on, its settings are written down nowhere, and no one knows whether it can be removed.

**What is missing.** The charter of the MCP Infrastructure Working Group sets a standard for the resources that the group manages. Each one should have an owner identified by name, a configuration that is recorded, and instructions covering maintenance, recovery, and removal. That standard applies to resources under the group's management. For another team's infrastructure, changes need agreement with the responsible owners.

**How the group's plans address it.** One initial deliverable is to document existing infrastructure, who owns it, and which tasks are still done by hand. That work fits the group's general definition of its output, which puts documentation for use and maintenance alongside working infrastructure and automation repositories.

**What should prevent a repeat.** A workflow that only creates resources leaves this kind of gap when people change roles. The group therefore counts automation as successful when it handles access changes, ownership transfers, and cleanup in addition to initial setup. In this case an ownership transfer would have given the resource a new owner, and cleanup would have removed it if it was unused. Where a step still needs manual action, the criterion requires that step to be documented.